**If a Claude API request gets refused and I'm not charged for it, does it still use up my rate limit?**

Yes. Every refused request counts against your rate limits, and billing has no bearing on that. A refusal here means a response that a safety classifier declined: HTTP 200 with `stop_reason` set to `refusal`. Billed or unbilled, it counts.

This matters if you are tempted to loop on a refusal. The same model usually declines the same request again, so resending it unchanged tends to use more of your limit without producing an answer. Falling back to a different model is the usual route, because each model has its own safeguards and another one can usually answer.